**Four accepted signature algorithms**

Only `RS256`, `ES256`, `ES384`, and `ES512` signatures pass, and only when they verify under the key set that the authorization server trusts for the token's `iss`. A good signature is one of several tests. The server also looks for its own issuer URL in `aud`, an `exp` that hasn't passed, a `jti` it has not seen before, and the `typ` header value `oauth-wag+jwt`. These tests belong to validating a workload authorization grant, which a self-hosted Claude Managed Agents deployment exchanges for an access token.